Priya builds the CI images for her company. The base image is the same one developers get on their workstations, so it carries a set of skills that the IT team placed there for everyone. When her pipeline runs Claude Code, those company-provided skills load too, and she wants the automated jobs to run without them.

Claude Code has an environment variable for this case: `CLAUDE_CODE_DISABLE_POLICY_SKILLS`. With the value `1`, Claude Code skips loading skills from the system-wide managed skills directory, the place where an operator provisions skills for a machine. It is meant for container or CI sessions that should not pick up operator-provisioned skills.

She exports it in the job script before Claude Code starts:

```bash
export CLAUDE_CODE_DISABLE_POLICY_SKILLS=1
claude
```

The managed directory can stay in the image for workstation users; the CI sessions simply don't load from it.